**`NotOffered` and `ChangeNotApplicable`**

`NotOffered` and `ChangeNotApplicable` are the exceptions that the two role executors in anthropics/commerce-agents map for the model. `ShoppingToolExecutor` maps `NotOffered`, defined in `shopping_agent/backend.py`, which covers one item or seller the store does not serve while the system itself is on. `MerchantToolExecutor` maps `ChangeNotApplicable`, defined in `merchant_agent/changes.py`. A port to another language, or an executor subclass, maps its own exceptions in `domain_error`, the mapping hook on `BaseToolExecutor`. It is then passed as `executor_class=` to the agent, the SDK toolset, or `build_server`.